**Q:** Two assumptions I'd like checked before building a test harness for Claude Managed Agents. First, with a plaintext advisor like `claude-opus-4-8`, I'll receive its thinking along with the advice. Second, I can post an event containing `{"type": "redacted"}` to imitate a redacted advisor's message. Right?

**A:** Both are wrong. The advisor, the model that a session's primary thread consults mid-turn in Managed Agents (beta), never has its thinking surfaced. A plaintext advisor gives your client readable advice text, but not the thinking behind it.

As for the second idea, `redacted` blocks travel only from the platform to you: they stand in for the advice when the advisor model's results are redacted. Clients cannot send them. Any event you submit that contains one is rejected with a 400.